**MCP Registry: preview status**

The MCP Registry, where Model Context Protocol (MCP) servers are published, is currently in preview and has not reached general availability. Until it does, breaking changes may occur and data may be reset. Anyone who encounters an issue with the registry is asked to report it on GitHub at https://github.com/modelcontextprotocol/registry/issues.